**Which tools does the Make plugin give Claude for working with scenarios?**

There are ten scenario tools in the Make plugin for Claude, all starting with the prefix `scenarios_`:

```
scenarios_list
scenarios_get
scenarios_create
scenarios_update
scenarios_delete
scenarios_activate
scenarios_deactivate
scenarios_run
scenarios_interface
scenarios_set_interface
```

Going by their names, the first five list, get, create, update and delete scenarios. The next two, `scenarios_activate` and `scenarios_deactivate`, form a pair for activating and deactivating a scenario, and running one has its own tool, `scenarios_run`. The last two, `scenarios_interface` and `scenarios_set_interface`, concern a scenario's interface.